`MODE_ENTER`, `MODE_REFRESH` and `MODE_EXIT` each have their own schedule in Anthropic's Python example of an orchestration mode, a Claude API session switch for default fan-out to parallel subagents. `MODE_ENTER` holds the full text and goes out once, at switch-on. `MODE_REFRESH` is a single line that is re-sent only after several user turns. `MODE_EXIT` goes out once, at switch-off.

```python
TURNS_BETWEEN_REFRESHERS = 10
MODE_REFRESH = "Orchestration mode is still on. Use the Workflow tool; see its standing consent section."
```